Skill bundles are how custom Agent Skills for Claude are authored. Each one is a directory with `SKILL.md` at its top level, and that file opens with YAML frontmatter holding `name` and `description`. Scripts or other resources that support the Skill live in the same directory. Once the bundle is uploaded, the Skill becomes available in your Claude Platform workspace.

```yaml
---
name: financial-skill
description: Helps analyze financial data.
---
```